A two-person startup runs a Claude-powered app whose backend keeps growing. Every new capability means that Tomás adds another definition telling Claude what a function does, plus the code that runs when Claude calls it. His server now carries all of that, and he would like someone else's code to carry it.

That handover is what the Model Context Protocol (MCP) provides. MCP shifts two burdens off the developer's own server: the tool definitions (the schemas that describe each tool) and the tool execution (the functions that do the work). Both move to dedicated, specialized servers called MCP Servers. Tomás connects his server to an MCP Server for the outside service he needs, and that MCP Server handles the heavy lifting. He does not have to build every tool function himself.